**Several of our automated jobs call Claude under service accounts. Can Anthropic's reporting separate their consumption from what people use?**

Yes, with the Usage and Cost Analytics API, which launched in beta on October 29, 2026 for Claude Console and Claude Enterprise organizations. It came with two endpoints for token usage and cost:

```
/v1/organizations/analytics/usage
/v1/organizations/analytics/cost
```

Results can be filtered and grouped by the user or service account behind each request, which lets you see a nightly job's tokens apart from an engineer's. Other dimensions available at launch included model, workspace and API key, so you can also ask which model or which key accounts for the spend. Send the `analytics-usage-cost-2026-08-24` beta header with each call.